**Which API paths do the data handling terms for Managed Agents dreams name?**

Three endpoints are listed as applicable:

- `/v1/agents`
- `/v1/sessions`
- `/v1/environments`

The terms have two parts. For zero data retention (ZDR), dreams are not eligible, apart from self-hosted Managed Agents under Legacy ZDR; sessions are stateful, and transcripts persist until you delete them. For HIPAA, dreams are not eligible, and that status extends to every Managed Agents sub-feature. Dreams are the research-preview feature of Claude Managed Agents on the Claude API that rebuilds an agent's memory store from past sessions.